The Yelp plugin for Claude handles restaurant reservations under one condition: the restaurant has to be supported. For a supported restaurant, a user can check reservation availability and book a table on Yelp. The plugin's Claude marketplace listing attaches the condition to both actions, so neither the availability check nor the booking is described as working for every restaurant.